# Rollout checklist: what goes before and after the 20.3155 update

Claude Desktop v20.3155.0 and v20.3155.1 came out on 2026-12-24, and v20.3155.2 followed on 2026-12-28. Each bundled Claude Code 2.1.358, and the notes of 20.3155.1 cover all three. For an administrator of a third-party (3P) deployment, the order of steps mattered.

**Before computers update**

- Add Claude Code 2.1.358 to SSH hosts if you install it there yourself or serve it from your own mirror. Without it, sessions on those hosts might not start. The SSH helper stayed as it was in 19.39161.1.
- If that isn't possible yet, know the limits that held until an update in January: 2.1.345 or later through your own launcher, and 2.1.347 or later in the folder for `sshHostProgramsPreinstalled`. A mirror had no such allowance.

**Only after all devices have updated**

- Use settings for single plugins. In an `allowedPluginMarketplaces` entry, set `installationPreference` to `by_plugin`; its `plugins` can then mark each one `available`, `auto_install`, `required`, or `not_available`. Older versions ignore the entry, and so does terminal Claude Code.
- Add the new `allowedEgressHosts` forms. `{"host":"*","tools":["WebFetch"]}` opens public pages to chats and tasks, and `{"host":"$packageManagers","surfaces":["claude","code"]}` opens GitHub, npm and the like to commands. If no plain host is listed, `"none.invalid"` keeps everything else closed.
- Remove other `mcp__session_info` entries from `disabledBuiltinTools`. The single entry `mcp__session_info__conversation_search` now blocks searching, listing, and reading a person's other chats and tasks, although a project's main chat can still read its threads.